Beatriz works in legal operations and has spotted wording she could improve in one of Anthropic's legal plugins. She is comfortable editing text files and wants to know how to send the change back and what terms cover the project.

Everything in the Claude for Legal repository (anthropics/claude-for-legal) is markdown and JSON, so her change is an edit to a file in one of those two formats. The contribution process is stated in three words: "Fork, edit, PR." Beatriz forks the repository, edits the file, and opens a pull request with her change.

As for the terms, the repository is licensed under the Apache License, Version 2.0, and the license text is in its `LICENSE` file. The copyright notice reads "Copyright 2026 Anthropic PBC."